Routing a request through an Anthropic MCP tunnel depends on finding the subdomain in its hostname. Anthropic's mcp-proxy does this by stripping the tunnel's domain from the incoming hostname and looking up what remains, such as `echo`, in `routes`. For that reason `tunnel_domain` is a required key. The Docker quickstart sets it alongside `listen_addr: ":8080"`, `log_level: info`, `tls.cert_file: /data/tls.crt` and `tls.key_file: /data/tls.key`. All of these settings live in `config/mcp-proxy.yaml`, which the `/create-docker-mcp-tunnel` command writes into the deployment directory.